**Does Anthropic need to hear from us after we link accounts, or is the portal enough? Our goal is sending user profile IDs from two AWS accounts and a Google Cloud project.**

Anthropic needs to hear from you. When you link cloud accounts in the Verification Portal in order to send user profile IDs, the follow-up step is to tell your Anthropic account team which accounts or projects you linked. In your case, name both AWS accounts and the Google Cloud project.

For this purpose, the link should come from the Anthropic organization that creates your user profiles. If you linked from a different one, raise that with the account team too, because you can't move a linked account to another organization yourself.